**Q: When a client from another company is on a call with Claude Meetings, I assume Claude leaves their remarks out of the transcript. Is that how it works?**

No, what outside guests say is included in the notes and transcript. On Claude Meetings calls that have outside guests, the thing that changes is Claude's behavior in the call's chat: Claude posts its notice there but doesn't reply there. A client on such a call will see the notice in chat and won't see Claude answering questions in chat, yet the client's words are still part of the written record. Anthropic advises making sure everyone on your calls is OK with being transcribed before adding Claude.